An expense-filing bot works inside a desktop finance program. Its runner hands every tool call from a turn to a thread pool, and a shared helper stamps `toolset_name` onto every result, including those from the bot's custom receipt-lookup tool.

Both habits need changing for client toolsets on the Claude Messages API. The computer use toolset (`computer_toolset_20260801`) and the browser use toolset (`browser_toolset_20260801`) each declare a fixed set of member tools that the application runs. When Claude makes several member calls in one turn, they form a batch action, and the application runs them in order. The thread pool should give way to a sequential loop for those calls.

As for results, only member results echo `toolset_name`, whose value is `computer` or `browser`. The helper should add it for member calls and leave it off the receipt-lookup result.